Latency climbs and gains shrink as a Claude thinking budget grows, so the largest number is not automatically the best one. For a quick task on Claude Haiku 4.5, begin close to 1,024 tokens, the lowest allowed value; for a complex one, begin at 16,000 or higher. Then look at the outputs and move the figure up or down. The figure being tuned is `budget_tokens`, part of the Messages API's deprecated extended thinking feature.